Clinical-development specialists and drug-development decision makers do not need to be told what non-responder imputation or an estimand is. Because they are the default readers, unless the request names another audience, a forecast report orients them rather than teaching basics. It uses the field's own vocabulary (pivotal trial, ITT, estimand, Phase 2 dose-ranging study) and avoids made-up names like "go bar" and "decision trial". There is no glossary, since each abbreviation gets one definition in place at first use. The clinical-trial-forecast skill from Anthropic sets these rules in its report style guide.